**Options for retrying a Claude Fable 5.2 refusal on another model?**

*Do I have to hand-roll this?*

No, writing it yourself is just one of three routes. When Claude Fable 5.2 refuses a request (HTTP 200 with `stop_reason: "refusal"`), you can send it to a different model through:

1. Server-side fallback, where the retry happens on the server.
2. The SDK middleware.
3. Retry logic in your own code.

Mind the conditions on the first route. Server-side fallback is a beta feature, offered on the Claude API and on Claude Models on Google Cloud (Anthropic managed). Check that your platform is one of those two before planning around it.